**Video rendering best practices in the Zoom plugin**

The Zoom plugin for Claude gives video rendering best practices for the Zoom Video SDK for Web. It advises preferring a single rendering pipeline or control rather than one independent renderer per participant. It also advises adding videos incrementally while measuring CPU/GPU usage, and considering lower-quality subscriptions for participants who are not the active speaker. The plugin says these points show up repeatedly in forum threads about "high CPU", "freezing" and "Safari/Firefox rendering".